**Two engineers plan a Go service on Claude Managed Agents**

**Priya:** My draft builds the agent in Go with `client.Beta.Agents.New` each time a user starts a task. Is that a problem?

**Tomas:** It is. Agents are persistent objects. You create one a single time, keep the ID that comes back, and give that ID to each `Sessions.New` call. The create call doesn't belong in the request path. In production it's part of setup.

**Priya:** So I move it into a setup script?

**Tomas:** That works when you have to provision programmatically, and that's the case in-code creation is meant for. The recommended route is different: describe the agent and the environment in files, commit them to version control, and sync them with `ant apply`, a command of the Anthropic CLI.

**Priya:** Then what is left for my Go code?

**Tomas:** The data plane, meaning the sessions it runs with the stored agent ID. The CLI takes the control plane, which is creating and updating agents and environments.

**Priya:** Here's why I created agents on the fly. Some tasks need their own system prompt.

**Tomas:** `Model`, `System` and `Tools` are set on the agent, but a session can override them. You use the `agent_with_overrides` form of the session's `agent` parameter, and the change lasts for that session only.

**Priya:** And a prompt change that every session should get?

**Tomas:** That's an update to the agent, so it's control-plane work. Edit the file and run `ant apply`.